When a Claude user wants a company's founded year, employee count, revenue, industry, tech stack, social links and a description of the business, those details are available together as a company profile. Profiles with these seven fields come from RocketReach, a connector listed in the Claude marketplace for contact and company data.